A shared vault holding a `wag` credential does not create a shared identity in Claude Managed Agents. The credential names the MCP server to call and leaves the caller unspecified. Each grant, the short-lived JWT that Anthropic signs, carries the ID of the agent making the call, and every agent receives an access token of its own. `wag` credentials belong to workload authorization grants, in beta on the Claude API for organizations that request access.